**`claude agents --json` in Claude Code**

`claude agents --json` lists the live Claude sessions as JSON. Claude Code added it in version 2.1.145 (May 19, 2026) for scripting, with tmux-resurrect, status bars and session pickers as example uses.

```bash
claude agents --json
```

That release also changed the terminal tab title of `claude agents`, which began to show how many sessions were awaiting input. A user who had alt-tabbed away from the window could then tell when an agent needed attention.